**How browser sign-in returns to Claude Code**

Three Claude Code commands start a browser sign-in: `/login` inside a session, and `claude auth login` or `claude setup-token` in the shell. Each opens a port on the local address `127.0.0.1`, and the browser hands the sign-in result back through that port. When the port can't be opened, Claude Code shows one of two messages. The cause is the same for both, but the outcome differs.

The first is a notice:

```text
The browser can't return the sign-in to Claude Code automatically. After you sign in, paste the code shown.
```

Here the sign-in carries on without the port, and nothing has to be repaired first. No browser opens. A URL appears under the notice; you open it in a browser, sign in, and paste the code the browser displays at the `Paste code here >` prompt.

The second is an error:

```text
Couldn't start the local listener that receives the browser sign-in. Try again.
```

This time the sign-in has stopped, which happens, for example, when input is piped into `claude auth login`. Run the same command again. If it stops the same way, use a token or API key in place of the browser. If you piped input, you can instead run `claude auth login` in a terminal, where it can accept a pasted code.

Versions before v2.1.305 behaved differently. Sign-in ended the moment the port couldn't be opened, and no URL was offered. The message read, for example, `Failed to start OAuth callback server: Failed to start server. Is port 0 in use?`. On those versions, either update Claude Code and sign in again, or sign in with a token or API key.